**Two ways to change a doc or design made from Claude Code**

After Claude Code fills in an artifact template, for example a Claude Docs document written for your team, you can revise it in either of two places. One is the session, where you continue to request changes from Claude. The other is the browser: following the link that Claude gave you leads to the template's own editor on claude.ai, where you make edits by hand. Templates work in sessions where artifacts are available and, on Team and Enterprise plans, once the organization has enabled them.